**Set Workspace Rate Limits (Claude API)**

Set Workspace Rate Limits is the Claude API endpoint that sets or clears rate-limit overrides for one rate-limit group in a workspace. It is called with POST, and its path carries two parameters, `workspace_id` and `rate_limit_id`:

```
POST /v1/organizations/workspaces/{workspace_id}/rate_limits/{rate_limit_id}
```

Both actions, setting an override and clearing it, belong to this same endpoint. Each request concerns a single rate-limit group within the workspace named in the path.